`scope_type[]` is an optional query parameter of the beta Claude API endpoint `GET /v1/organizations/spend_limits`. It narrows the result to spend limits whose scope type is in the array, which holds up to 100 items. Accepted values are `organization`, `organization_service`, `rbac_group`, `seat_tier`, `usage_tier`, `user` and `workspace`. Leaving it out returns all limits. A scope type that doesn't apply to the organization gets a 400 error.

```bash
curl -g 'https://api.anthropic.com/v1/organizations/spend_limits?scope_type[]=user' \
    -H 'anthropic-version: 2026-10-21' \
    -H 'anthropic-beta: spend-limit-reads-2026-09-26' \
    -H "Authorization: Bearer $ANTHROPIC_API_KEY"
```